"Flags" is the final heading of the portfolio-rebalance-review drift-analysis template in Anthropic's Claude for Financial Advisors plugin, ahead of the footer. It contains six items, in this order: band breaches, cash drag, concentrated positions, style drift within an asset class, reference on file, and open data-quality items. The "reference" in that list is the yardstick the household is measured against, such as an IPS (investment policy statement) or an assigned model.